**Q: I assume a Zoom Phone site's custom outbound caller ID numbers can be edited with a PATCH, like the site's other settings. Is that right?**

No, there is no `PATCH` listed for them. The Zoom Phone API reference in the partner-built Zoom plugin of anthropics/knowledge-work-plugins shows three methods on `/phone/sites/{siteId}/outbound_caller_id/customized_numbers`, the path for a site's customized outbound caller ID phone numbers. `GET` lists the numbers under the operation ID `listSiteCustomizeOutboundCallerNumbers`. `POST` adds numbers (`addSiteOutboundCallerNumbers`), and `DELETE` removes them (`deleteSiteOutboundCallerNumbers`). The listed ways to change the set of numbers are therefore adding and removing. `PATCH` does appear for individual site settings, at `/phone/sites/{siteId}/settings/{settingType}` (`updateSiteSetting`), but that is a separate path.